The `limit` parameter on the Claude Admin API's list methods in the Python SDK sets the size of each page. It does not cap how many results a loop receives, because the SDK requests more pages automatically during iteration. This applies to `client.organization.users.list`, `client.organization.invites.list`, `client.organization.workspaces.members.list`, and `client.organization.api_keys.list`.

```python
client = anthropic.Anthropic()

invites = client.organization.invites.list(limit=10)

# Pages hold 10 invites; the loop continues past the first page.
for invite in invites:
    print(f"{invite.id}: {invite.email} ({invite.status})")
```